**What the Postman plugin includes**

The Postman plugin for Claude lists seven included items on its claude.com marketplace page. Six of them are named for areas of API work: `ai-readiness`, `api-discovery`, `api-documentation`, `api-engineer`, `api-mocking` and `api-monitoring`. Each of those six comes with a description of when it should be used. The seventh item is `SessionStart`, which the listing describes with the words "Runs when a session starts".